Agent Skills on Claude Platform on AWS cover document generation in four formats: PowerPoint, Excel, Word and PDF. They are among the things an organization gains by migrating from Amazon Bedrock. The move also provides the Claude Console, where quotas are visible and usage analytics are available, and it gives the organization direct support from Anthropic, which operates the platform.